When a tool on an external MCP server answers with `resource_link` blocks, the Python Agent SDK exposes those links as a list of dicts, each using the keys of the TypeScript type `SDKMcpResourceLink`. Two minimum versions apply: 0.2.150 for the Python SDK and v2.1.257 for Claude Code, the second being met by the CLI that ships with that SDK version. Results from subagents do not include the list. To find it, look in `UserMessage.tool_use_result` under `resourceLinks`.

```python
if isinstance(message, UserMessage) and message.tool_use_result:
    for link in message.tool_use_result.get("resourceLinks", []):
        print(link)
```